**Q: We pull Microsoft Clarity data programmatically and keep running into limits. Does the Automations.app Clarity plugin have a skill for the export side?**

It does: `clarity-data-export-window-limit`, one of the skills in Clarity Insights Skills - Automations.app on the Claude marketplace. It can be used in two ways. Given a result from the Microsoft Clarity Data Export API, it reviews that result, provided the result is authorized and sanitized. Alternatively, it plans an aggregate export contract that is secure and bounded. The issues it diagnoses include UTC rolling windows, the three-dimension limit, quotas and the row cap, so limits of the kind you describe are within its scope.